**Removing a Cowork thread while keeping its files**

To get rid of a thread and keep what Claude produced in it, delete it through the thread's menu inside the project. The project then holds those files in a folder that carries the thread's name. Identical content isn't duplicated; a different file whose name is taken becomes something like `costs 2.xlsx`. A second confirmation appears when keeping the files isn't possible, as with an unreadable file, before they are deleted along with the thread. Threads require the project coordinator and a Claude Desktop deployment with the organization's own model provider.